# Troubleshooting: missing Design options in Claude Desktop on 3P

**An app isn't listed under Export > Send to.**
In Claude Desktop on third-party (3P), sending a design to an app like Miro, Canva, or Gamma starts with version 20.10192.0, so check the version first. Then check the connector. **Send to** leaves out any app that isn't supported, any app whose connector hasn't been set up for this user, and any app whose connector the user switched off.

**Nobody in the organization can send designs to other apps.**
Two organization-level conditions block sending. One is this setting in the MDM configuration or bootstrap response:

```json
{
  "artifactsConnectorsEnabled": false
}
```

The other is HIPAA-ready status, which applies to organizations on the Enterprise Admin Console.

**Sending fails only while the design sits next to a chat.**
The chat may not have advanced file analysis, and a design open beside such a chat can't be sent from that spot. The workaround is to go to **Artifacts** in the sidebar, open the design, and send it from there.

**The drafted design system's card has no Save plugin button.**
A design system is a folder of plain files that gives Claude a brand. In version 20.10192.0 or later, Claude can deliver a drafted one as a single file, and **Save plugin** on the file's card adds it under **Settings > Design systems** on the computer. The button isn't available where an administrator set `userPluginUploadsEnabled` to `false`. When the card has no button, add the design system's folder instead.

**New design system doesn't offer Using Claude.**
**Settings > Design systems > New design system > Using Claude** also needs 20.10192.0 or later, and `userPluginUploadsEnabled` set to `false` removes it too.